**Prompt first, upgrade later: advice from Claude Academy's Introduction to Evals**

Claude Academy's Introduction to Evals course gives a rule for a model that scores below your accuracy floor, the minimum eval score you require before using a model. Read the cases it failed and fix the prompt before paying for a bigger model. The reasoning is about cost and speed. A bigger model raises the price of every request sent after the switch, while a prompt change takes a few minutes and can be tested right away by rerunning the same cases.